A developer's script stores a ticketing service's key for an event-booking agent and says nothing about where in a request the key may appear. The developer assumes that silence gives the strictest behavior.

It does not. In Claude Managed Agents (beta), `injection_location` on a vault's environment variable credential controls whether the real secret replaces its placeholder in request headers, in request bodies, or in both. When a create request leaves the object out, both locations are enabled. An update alters only the fields it contains, so sending `header` alone leaves `body` as it was. Naming both fields removes the doubt, provided the service reads its key from a header:

```json
{"header": true, "body": false}
```

Header-only injection has a limit. Code in the sandbox can still use the ticketing key against every host the credential allows, so that host list needs to be narrow too.